A dental practice group has customers who may not pay, equipment that is wearing out, a recently acquired clinic and several rented offices. Its finance manager wants to confirm how each appears on the year-end statement of what the group owns and owes.

The financial-statements skill in Anthropic's finance plugin covers these items in its balance sheet reference. Accounts receivable is shown net of the allowance for credit losses (ASC 326). Property and equipment is shown net of accumulated depreciation. Goodwill is not amortized, and is instead tested for impairment annually (ASC 350), which applies to any goodwill from the clinic purchase.

For the offices, the skill says to recognize right-of-use assets and lease liabilities for both operating and finance leases (ASC 842). The skill does not provide financial advice and says qualified financial professionals should review statements before reporting or filing.